Suppose a team reaches Claude through a cloud platform and wonders whether it needs direct Claude API credentials to load a folder of instructions, scripts, and resources into a request. It does not, provided that the platform offers Skills, because credentials for such a platform satisfy the requirement too. One more item is needed either way: the code execution tool, placed in the request's `tools` array. Credentials plus that tool make up the full list of prerequisites for using Agent Skills.